**Q: Should I keep a long-lived setup token around so our MCP tunnel's server certificate can keep renewing? This is Claude Enterprise.**

Renewal doesn't use a token. In a Claude Enterprise MCP tunnel install on the setup token option or the "Your own CA" option, a renewal job runs daily. It acts once the server certificate has 30 days or less left, and it signs the replacement with the certificate authority (CA) belonging to that install. The process involves no API call, and the install's proxy doesn't have to be restarted afterward.

The "Your own server certificate" option is the exception. There you renew the server certificate yourself, and that covers every install made with `kubectl apply`.